**Design note: moving our test runner to async tools**

*Context.* Our agent uses the Claude Messages API with two kinds of custom tools: file lookups that return in seconds and `run_tests`, which takes 4 minutes. We want to acknowledge the test call immediately, let Claude carry on, and hand over the test outcome when it is ready. The Messages API calls this async tools.

*Scope.* Only `run_tests` becomes async. The feature is intended for minutes-long work such as test runs, builds and jobs on other systems. The lookups keep ordinary results, because a delayed result usually costs an extra request and response, which a seconds-long tool doesn't justify.

*Expected flow.* In the simplest case, one test run spans three requests:

1. We send the task, and Claude calls `run_tests`.
2. We immediately return a result with `status: "running"`. Claude mentions that the tests are running and calls `wait`, the tool it uses when it can only pause for a result.
3. After the tests end, we send a result for `wait` together with a second `run_tests` result holding the outcome, and Claude names the failed test.

*The idle period.* Between steps 2 and 3 we have no request in flight. The `wait` call simply stays unanswered on our side until the run completes.

*Out of scope.* Whether our Python service uses `AsyncAnthropic` or `@beta_async_tool` is a separate matter. Those relate to async functions in our own code and have no connection to the async tools feature.